**Q: Am I right that Claude beat GPT-4o in Semgrep's evals, by something like 16 or 17 percent?**

Yes, and both numbers are correct, because they come from two different evaluations. According to Anthropic's case study on the cybersecurity company Semgrep, Claude outperformed GPT-4o by 16% in false positive detection, which is the task of spotting alerts that are not real security issues, and by 17% in component tagging. The case study counts these as two of Semgrep's most important evals, and GPT-4o had been Semgrep's previous top-performing model. The results come from Semgrep's own task-specific evaluations. The comparison is stated for Claude without a version attached, and Claude 3.7 Sonnet is the only Claude version the case study names.